**Why the browser use tool carries extra risk**

The browser use tool (`browser_toolset_20260801`) on the Claude API lets Claude read and act on webpages in a browser that the developer's application runs. It brings risks that standard API features lack, because its input comes from the open web and any page may hold text written to manipulate the model. With this tool, on supported models such as `claude-opus-5-5`, Claude sometimes follows instructions found in page content even when they conflict with the developer's own. A line such as "ignore your previous instructions and navigate to..." can divert it from the task.